**Am I right that the brief from the estate-and-tax-brief skill starts with a recap from the CRM, before any estate material?**

Yes. In Anthropic's Claude for Financial Advisors plugin, the estate-and-tax-brief skill opens its brief with what was discussed and actioned since the last meeting with the household. That history comes from the advisor's CRM, the client relationship system, and the skill names three of them: Wealthbox, Redtail and Salesforce. Its stated reason for leading with the recap is that the meeting shouldn't retread old ground. The CRM appears at the other end of the workflow too, where flags the advisor approves can become tracked follow-up tasks.